**Whose account changes an issue from a shared page**

If a teammate opens a status page you published from Claude Code and selects a control that updates an issue, the update is made through the teammate's account. Select it yourself and it goes through yours. Pages can do more than read data because Claude Code artifacts may offer controls that invoke MCP connector tools with side effects, such as posting a message. Artifacts are web pages on claude.ai, and their connector calls work on Pro, Max, Ultra, Team, and Enterprise plans with Claude Code v2.1.209 or later.